**Which models and Claude Code versions support fast mode on Claude Models on Google Cloud (Anthropic managed)?**

Opus 5.5 and later qualify, and so does Fable 5.2. Fast mode is the Claude Code configuration that speeds up a supported model for a higher price per token. On this provider, the version requirements are:

- Claude Code v2.1.352 or later as the baseline
- Claude Code v2.1.354 or later for Opus 5.6

Fast mode is not available in the Code tab of Claude Desktop when you use Claude Models on Google Cloud (Anthropic managed). This provider is also distinct from Google Cloud's Agent Platform, which has a different list: there, fast mode covers Opus 5.6 and Fable 5.2.